Pinning a minor version is part of the standard root setup for Anthropic's Terraform provider, which is in beta and is expected to introduce breaking changes. A developer looks up the newest minor version on the Terraform Registry and writes it in place of the example `0.3.0`. The constraint sits next to the address `anthropics/anthropic` in the root's `required_providers`:

```hcl
terraform {
  required_providers {
    anthropic = {
      source  = "anthropics/anthropic"
      version = "~> 0.3.0"
    }
  }
}
```